**Decision Guide: Which Zoom Windows Meeting SDK Controller Fits the Feature?**

In the Zoom Windows Meeting SDK, each feature has a controller obtained from `IMeetingService`, the meeting service. The choices below follow the controller list in the Zoom plugin's architecture guide, found in Anthropic's knowledge-work-plugins repository.

**For the basics of a meeting:**
- To mute or unmute audio, call `GetMeetingAudioController()`.
- To start or stop video, call `GetMeetingVideoController()`.
- Screen sharing goes through `GetMeetingShareController()`, and meeting chat through `GetMeetingChatController()`.
- Participant management belongs to `GetMeetingParticipantsController()`, and waiting room management to `GetMeetingWaitingRoomController()`.
- Recording and raw data come from `GetMeetingRecordingController()`.

**For structured sessions and audience features:**

| Need | Getter | Interface |
|---|---|---|
| Breakout rooms | `GetMeetingBOController()` | `IMeetingBOController` |
| Webinars | `GetMeetingWebinarController()` | `IMeetingWebinarController` |
| Q&A | `GetMeetingQAController()` | `IMeetingQAController` |
| Polls and surveys | `GetMeetingPollingController()` | `IMeetingPollingController` |
| Whiteboard | `GetMeetingWhiteboardController()` | `IMeetingWhiteboardController` |
| Live streaming | `GetMeetingLiveStreamController()` | `IMeetingLiveStreamController` |

**For AI features:** AI Companion uses `IMeetingAICompanionController`, returned by `GetMeetingAICompanionController()`. A separate getter, `GetMeetingSmartSummaryController()`, covers smart summary, but the guide's list marks it as deprecated.

**When two features sound alike:** language interpretation and sign language have different getters, `GetMeetingInterpretationController()` and `GetMeetingSignInterpretationController()` respectively. Remote support and remote control are also separate. Remote support uses `GetMeetingRemoteSupportController()`, while remote control uses `GetMeetingRemoteController()`.